`files` covers text attachments as well as uploads on a message returned by Get chat messages, part of the Claude Compliance API for Claude Enterprise organizations. Pasted text is one such attachment. It sits alongside the PDFs, images, spreadsheets and documents that the user attached to the message, each as claude.ai stored it. The array can be `null`, and on an assistant message it can also include files that Claude gave the user from a session in the cloud.